**Q: I set my project to public when I created it and now regret it. Do I have to delete it and start over?**

You don't. On Team and Enterprise plans, a classic Claude project that you created can move between public and private whenever you like, in either direction.

1. Open the project.
2. Click "Share" to the right of the project name.
3. Under General access, click the current setting and choose the other one.

In your case, click "Everyone at [your organization]" and select "Only people invited" to make the project private. Going the opposite way, click "Only people invited" and select "Everyone at [your organization]" to make it public. This assumes your admin has public projects and project sharing enabled.